**Q: I zip my input list together with the results of a Claude Message Batch, since result 1 belongs to request 1. Some answers seem mismatched. Why?**

The Message Batches API makes no guarantee about result order, so pairing by position is unreliable. Match on `custom_id` instead. This is the identifier you assign to each request when you create the batch, and it exists so you can connect a result to the request that produced it.

Two rules apply. Every `custom_id` must be unique within its batch. It should also be meaningful to you: a value tied to your own record, such as `product-1042`, makes the lookup easy.